**Q: Our identity provider creates most of our groups in Claude Enterprise. I'm writing a cleanup script and was planning to drop a few people from those groups with the Claude API. Any reason that won't work?**

It won't work for those groups. An RBAC Group provisioned by an identity provider has the source type `"scim"`, and the Claude API cannot modify the membership of such a group. That rules out using the Remove RBAC Group Member endpoint, `DELETE /v1/organizations/rbac_groups/{rbac_group_id}/members/{user_id}`, on any of them. Your script should skip groups with source type `"scim"` and call the endpoint only for the remaining ones. The RBAC Groups API as a whole is available only to Claude Enterprise organizations.